The effort parameter steers adaptive thinking, the mode in which a Claude model decides how much to think. Its Claude API default is `high` for Claude Fable 5.2 and `medium` for Claude Opus 5.6, Claude Sonnet 5.6 and Claude Haiku 5.5. Fable 5.2, Opus 5.6 and Sonnet 5.6 have adaptive thinking always on. Haiku 5.5 supports adaptive thinking but does not carry the "always on" label.